When a contractor left a mobile-game studio, the admin removed her Google Cloud access and assumed that her nightly agent, which sorts player bug reports, would stop as well. The next morning a fresh batch of sorted reports had appeared.

This is the expected behavior on Claude Models on Google Cloud (Anthropic managed). The contractor had created a scheduled deployment, the Claude Managed Agents resource (beta, header `managed-agents-2026-04-01`) that starts agent sessions on a cron schedule. On that platform, revoking the creator's Google Cloud access doesn't halt the deployment. Someone has to pause or archive it, shown here in Python:

```python
# Stop scheduled triggers; can be unpaused later
client.beta.deployments.pause(deployment.id)

# Or end the schedule permanently
client.beta.deployments.archive(deployment.id)
```

Pausing lets sessions that are already running continue. Archiving is terminal, and the deployment can't be modified afterward.